CLI authentication options for `ant`, the Claude API's command-line tool, cover cases that the browser sign-in of `ant auth login` does not. They include a way to sign in on a host that has no browser. They also include other methods of authenticating: Workload Identity Federation, an API key, and Google Cloud credentials, the last of which are for Claude Models on Google Cloud (Anthropic managed).